**What clicking an Action does**

An Action in the Claude Agent SDK email-agent demo is a specific operation offered in the chat, and clicking it directly executes code. All parameters are already filled in at the moment of the click. The running code has access to email operations, AI and external APIs. Every execution is logged, which provides an audit trail and supports debugging.